The `requests` parameter of the Message Batches API takes the list of Messages requests that make up a new Message Batch. Each item has two parts: `custom_id`, a unique identifier for that request, and `params`, an object with the standard Messages API parameters such as `model`, `max_tokens` and `messages`. One item has this shape:

```json
{
  "custom_id": "my-first-request",
  "params": {
    "model": "claude-opus-5-6",
    "max_tokens": 1024,
    "messages": [{"role": "user", "content": "Hello, world"}]
  }
}
```